**Q: How does an agent even know my skill exists before it has read the instructions?**

That is the job of discovery, the first of the three stages in which agents load Agent Skills. At startup, the agent loads just two items from each available skill: its name and its description. This is enough for the agent to know when the skill might be relevant. The full instructions in `SKILL.md` are not loaded at this point. Both items come from the metadata in `SKILL.md`, where `name` and `description` are the minimum fields, so the description is where you say what kind of task the skill is for.